**After our Claude Desktop moved from the cloud provider to Claude Enterprise, some of my Code sessions showed up and others didn't. All of them were in folders on my laptop. Why the split?**

Check folder trust first. In this migration, Code sessions move automatically when they are in folders that Claude Code on your computer trusts. Sessions in untrusted folders on that computer wait for you to act. To bring them over, trust the folder, then add the sessions in **Settings > Privacy > Import**. Separately, session folders that your organization's `allowedWorkspaceFolders` setting leaves out aren't migrated, and sessions on SSH hosts follow their own rules.